Noor tracks what a large code migration costs in time and tokens, and she needs each step recorded in a format she can load without cleanup.

The Claude Code Migration Kit's 00b judge-setup prompt, which builds the harness comparing old and ported code, has Claude append one timestamped line for the step to `migration/cost-log.tsv`. If the file is absent, Claude creates it with this header:

```
step\ttimestamp\twall_clock_min\ttokens\tsubagents\tmodel
```

Rows are plain tab-separated values with no `key=` prefixes. Real values go in where they are available, and `unknown` goes in where they are not. The prompt gives this as a valid row:

```
3	2026-06-11T14:02Z	21	2035336	35	claude-sonnet-4-6
```

The step number and values in Noor's log will differ from that example, but the prompt says the format does not change.